SEP-1303, a Model Context Protocol (MCP) proposal created 2025-08-05 and now Final, proposes that input validation errors raised by a tool be treated as Tool Execution Errors instead of Protocol Errors. Tool Execution Errors are reported inside the tool result, while Protocol Errors are standard JSON-RPC errors. The aim is for language models to get the validation feedback in their context window, correct their own arguments, and finish the task without a person stepping in. For present-day requirements, the current MCP specification is authoritative.